# Incident review (fictional): two Bundles where one was wanted

**System.** A deployment script that calls the Claude Tag API (beta, Claude Enterprise organizations only) to create a Claude Tag Bundle, add a credential and a domain entry to it, and attach it to a Slack channel.

**What happened.** The create-Bundle request timed out and a generic wrapper resent it at once. Both requests had succeeded, leaving two Bundles.

**Cause.** Each request to create a Bundle makes a new one. The wrapper's author had counted on an `Idempotency-Key`, which no Claude Tag API endpoint takes.

**Why the later steps caused no damage.** All other changes are safe to repeat, since a second request leaves the resource as the first left it:

* Attaching a Bundle again returns `200` with the existing Bundle target, the record of that attachment.
* Adding the same credential or domain entry again creates no duplicate and returns `409` with `credential_already_exists` or `domain_already_exists`.
* Deleting something twice returns `404` the second time because it is already gone.

**Actions.**

1. After a timeout or `5xx` on Bundle creation, pause briefly, list the organization's Bundles, and resend only if the Bundle is missing.
2. Handle `429` on its own path: wait the number of seconds given in `retry-after`, then resend. The same rule applies when a request to set up a channel is throttled by Slack's own rate limits and not by the API's budget.
3. Stop raising an exception on unfamiliar values of `error.details.error_code`. New codes might appear at any time, so the wrapper now stores the code as a plain string and, when it doesn't recognize one, decides by the HTTP status.